**When entries appear in `launch-demos/`**

The `launch-demos/` directory of the GitHub repository anthropics/claude-code-playground, which gathers demos shown at model launches, has two rules about timing and content. Entries are added on or after a model's launch day, and they "only ever reference publicly available models." The Anthropic DevRel team maintains the repository as a playground of Claude Code setups, skills and demos, and states that it is not an official Anthropic product.